A learning-and-development lead at a consultancy ran a workshop on claude.ai and wants to know whether attendees actually changed their habits. Her current method is a survey that few people answer.

Her organization is on a Claude Enterprise plan, so an API key with the `read:analytics` scope can call `GET /v1/organizations/analytics/users`, the List User Activity endpoint. In each user's row, the `chat_metrics` object (type `AnalyticsChatMetrics`) describes that person's claude.ai activity on the requested day:

- `message_count`: messages the person sent.
- `thinking_message_count`: messages that used extended thinking.
- `shared_conversations_viewed_count`: how many times they opened a shared conversation in a project.
- `connectors_used_count`: invocations of MCP (Model Context Protocol) connectors.

Requesting one `date` before the workshop and one after lets her compare attendees directly. Figures typically arrive with a 1-day lag and may shift by a few percent over the following days.